A rejection sent to the wrong job applicant cannot be taken back, and a decline that reaches someone meant to get an interview invite is the kind of mistake an owner remembers for years. The owner can only catch such an error by seeing names, since a number alone cannot be audited. For this reason Anthropic's Small Business plugin, in its hiring-screener skill, directs Claude to list each recipient by name at the approval step, declines included.